**`ZOOM_REDIRECT_URI` and `ZOOM_ACCOUNT_ID` compared**

The OAuth skill of the Zoom plugin for Claude, published under `partner-built/zoom-plugin` in Anthropic's knowledge-work-plugins GitHub repository, defines four standard `.env` keys for Zoom OAuth. They are `ZOOM_CLIENT_ID`, `ZOOM_CLIENT_SECRET`, `ZOOM_REDIRECT_URI` and `ZOOM_ACCOUNT_ID`. The last two are conditional: each is required for one kind of OAuth, and the kinds are different.

| | `ZOOM_REDIRECT_URI` | `ZOOM_ACCOUNT_ID` |
| --- | --- | --- |
| Required for | User-level OAuth | S2S OAuth |
| Used for | Authorization code callback | Account-level token grant |
| Where to find it | Zoom Marketplace -> OAuth redirect/allow list | Zoom Marketplace -> Server-to-Server OAuth app credentials |

S2S stands for Server-to-Server. According to the plugin's environment variables reference, an S2S integration needs `ZOOM_ACCOUNT_ID` for its account-level token grant, and the value comes from the credentials of the Server-to-Server OAuth app in Zoom Marketplace.

User-level OAuth has a different need. There the reference requires `ZOOM_REDIRECT_URI`, which serves as the callback for the authorization code. A developer looking for it checks the OAuth redirect/allow list in Zoom Marketplace.

Both values come from Zoom Marketplace, then, but from different parts of it, and they do unrelated jobs. One supplies a callback address in a user-level flow, and the other supports a token grant made at the level of the account. When filling in a `.env` file from the list of four keys, a developer first settles which kind of OAuth the app uses, since that choice determines which of these two keys the reference marks as required.